**What does `cma-server reseal` have to do with upgrading? It's on a to-do list that I was handed for our self-hosted Claude Managed Agents 0.14.0 install.**

It relates to the encryption key. Releases after 0.14.0 won't start the server without one, and you supply it through `CMA_STORE__CREDENTIALS_ENCRYPTION_KEY`, which is one of the database settings.

Whether you need the command depends on your old setup. If the deployment ran with no encryption key, its stored credentials don't work on the new release until you run this after the upgrade:

```bash
cma-server reseal
```

The order is to set the key first so that the server can start, finish the upgrade, and then reseal. This applies to upgrades from 0.14.0 or any earlier release.